Whether a team runs on Claude Models on Google Cloud (Anthropic managed) or Claude Platform on AWS, the Anthropic Terraform provider covers the same needs with these resources, plus any data sources they have:

| Need | Resource |
| --- | --- |
| Agent | `anthropic_beta_agent` |
| Environment | `anthropic_beta_environment` |
| Vault | `anthropic_beta_vault` |
| Vault credential | `anthropic_beta_vault_credential` |
| Skill | `anthropic_skill` |
| Memory store | `anthropic_beta_memory_store` |
| Memory | `anthropic_beta_memory` |
| Workspace | `anthropic_workspace` |
| External key | `anthropic_external_key` |
| Telemetry destination | `anthropic_telemetry_destination` |

Names that contain `beta_` mark calls to a beta API.